**Q: Client object is created, and now I'm staring at it. How do I describe a prompt and send it with Anthropic's Java library?**

Describe the request in a `MessageCreateParams` object, then pass it to `client.messages().create(...)`. The builder takes the model id, a cap on tokens and the user's text:

```java
import com.anthropic.models.messages.MessageCreateParams;
import com.anthropic.models.messages.Message;

MessageCreateParams params = MessageCreateParams.builder()
    .model("claude-opus-5-6")
    .maxTokens(16000L)
    .addUserMessage("What is the capital of France?")
    .build();

Message response = client.messages().create(params);
```

Claude's reply comes back as a `Message`. Check the import when your IDE offers choices: the Anthropic Java SDK defines a second `MessageCreateParams` in `com.anthropic.models.beta.messages`, which belongs with `client.beta().messages()`. For `client.messages()`, import from `com.anthropic.models.messages`.